**Q: We ran a couple of AI pilots in our clinical group and they went well. How does Anthropic suggest a life sciences company take things from there to the rest of the organization?**

That stage is "Scale impact," the third and final step of the approach in Anthropic's Enterprise AI Transformation Guide for Life Sciences. In this step, successful pilots expand across the business by two means that the guide names: structured rollout programs and centers of excellence. The step applies to pilots that have succeeded. It follows "Lay the foundation," which covers strategy, stakeholder alignment, and governance, and "Launch a pilot," in which teams run carefully chosen pilots that show value quickly while building expertise.